Oleksandr, a mobile developer, wants Claude Code to read his queued corrections now, but a long build is running and he doesn't want to lose it.

`Ctrl+Enter` (Claude Code v2.1.275 or later) sends queued messages immediately, and its effect on the turn depends on the situation:

* If Claude is running shell commands, subagents, or other work that can move to the background, that work moves there and keeps running. Claude reads the messages in the same turn.
* If Claude is only writing a response, or running something that can't move to the background, Claude Code interrupts the turn and sends the messages next.
* If a `!` shell command is queued ahead of the messages, the key interrupts the turn.

His version matters. Before v2.1.281, the key interrupted the turn even when the work could have been backgrounded.